**Q: Is there some kind of catalog of MCP servers I can look through? I'd like to see what exists before I think about writing one.**

Yes, the MCP Registry. Go to https://registry.modelcontextprotocol.io/ to browse the servers that have been published to it. MCP stands for Model Context Protocol, and MCP servers expose tools, prompts and resources that a client such as Claude can use. If you find a remote server you want, meaning one hosted on the internet, you can connect it to Claude by adding its URL as a Custom Connector in the Connectors settings. The usual precautions apply: verify the server's authenticity and connect only to servers from trusted sources.